**Go SDK: no `CreateEnrollmentURL`?**

*Moving a C# service to Go on Claude Platform on AWS. I guessed the enrollment link method would keep its name, but I can't find it.*

In Go the verb is `New`: `client.Beta.UserProfiles.NewEnrollmentURL()`. Your C# original is `client.Beta.UserProfiles.CreateEnrollmentUrl()`. Both create a Verification Portal enrollment link for a user profile through `POST /v1/user_profiles/{id}/enrollment_url`, the call used on Claude Platform on AWS, and both sit in the beta namespace.

Casing and verbs differ in the other SDKs too:

- Java: `client.beta().userProfiles().createEnrollmentUrl()`
- PHP: `$client->beta->userProfiles->createEnrollmentURL()`
- Rust: `client.beta().user_profiles().create_enrollment_url()`